**Q: Claude Code burns through a ton of greps every time it needs to find where a function is called in our huge repo. Is there a smarter way?**

Yes. Install a code intelligence plugin. These Claude Code plugins connect Claude to a language server, the kind of program that understands a language's symbols and types. Once connected, Claude can go straight to a symbol's definition, list the places that reference it, and see type errors directly, without scanning the directory tree.

The benefit is largest in big codebases, where tracking down a definition or its usages by searching can take many file reads and grep calls. Pick the plugin for your language, and make sure that language's language server binary is present on your machine, because the plugin needs it.